**Out of curiosity, is HIPAA eligibility decided piece by piece inside Claude Managed Agents, so that some parts qualify while dreams don't?**

It isn't split up that way. HIPAA ineligibility applies to all Managed Agents sub-features, so none of them qualifies. Dreams, the research preview jobs in which Claude reviews earlier sessions and produces a cleaned-up memory store, are one of those sub-features and carry the same "not eligible" status. Three endpoints fall under this data handling status: `/v1/agents`, `/v1/sessions` and `/v1/environments`. The exception for self-hosted Managed Agents under Legacy ZDR is attached to the zero data retention status, and the HIPAA status lists no exception.